To read a Claude Code plugin validation result from a script, look up the verdict in `success`, the resolved path in `target`, and whether warnings were treated as errors in `strict`. Files with problems or notes appear in `contents`, each with `file` plus `errors`, `warnings` and `notes` arrays. The manifest's result is in `manifest`, which is `null` for runs without one. Where one directory has both a marketplace file and a plugin manifest, check `manifest` for the marketplace and `contents` for the plugin. These fields belong to the single JSON object that `claude plugin validate` sends to stdout with `--json`, from v2.1.259.